The Formative Check in the ELA plan of the `k12-lesson-differentiation` skill has two required elements. One is a mid-lesson checkpoint during reading or writing work time that names a specific trigger or artifact; 'Circulate and observe' does not pass. The other is an exit ticket with explicit sort criteria, stating what a student must produce or demonstrate in that particular lesson to land in Got it, Almost there or Needs re-teaching. Generic bucket labels without lesson-specific criteria also do not pass.